Priya manages one branch of a roofing company that has several. Her reps, the production crew and the owners will all use the same assistant, and she wonders whether she has to set up who sees what for each of them.

According to its listing in the Claude marketplace, the Trussi AI plugin scopes data automatically by role and by branch. The plugin connects the Trussi roofing CRM to Claude, and the listing says this scoping means reps, production staff and owners "each see the right data." So what comes back when one of Priya's reps asks a question depends on that person's role and branch. The listing also says each request is account-scoped and capability-checked exactly like the Trussi app.